**Where the wording of a deployment's initial user message appears**

To read the words that a Claude Managed Agents deployment sends as a user message just after each session is created, look in the message's content blocks for the text block. That block carries one value only, a read-only String containing the text content. Block and attribute are both called `text`, so the name appears twice at the end of the path in the `anthropic_beta_deployments` data source of the beta Anthropic Terraform provider:

```
items.initial_events.user_message.content.text.text
```